Four questions come before using threads in a Claude API project. Which rules apply to the field? Does the project depend on a feature that is unsupported with threads? Is the feature available where the project runs? What are its data retention terms? Each has an answer specific to Message Threads, the advanced feature whose field is named `thread`.